Sofia spends whole afternoons approving her coding assistant's edits one at a time, even on tasks whose plan she has already agreed to. She can't start a second task because the first keeps waiting for her.

Claude Code auto mode fits this situation. As Claude Academy's AI-native SDLC playbook describes it, the engineer iterates on and approves the plan, and Claude then applies each change without a per-edit prompt. Sofia's job shifts from watching the agent make edits and reviewing its actions to reviewing artifacts after longer autonomous sessions. Used with worktrees, auto mode also enables parallelism across individuals and the team. The playbook makes auto mode the default for routine work only as guardrails mature: a tuned `CLAUDE.md`, skills that encode policy, hooks that block unsafe actions, and a test suite Claude can run.